**Where do I change what the research analyst says and which model it uses in the Chat SDK × Claude Managed Agents quickstart?**

Edit `setup/agent-config.ts`. In this quickstart, which lives at `managed-agents/chat-sdk` in the anthropics/claude-quickstarts GitHub repository, that one file holds the model and the system prompt, and together those make up the analyst agent's entire behavior. The agent's name is set there too. The agent runs on Claude Managed Agents, where Anthropic hosts the agent and its sessions server-side, so a local edit has to be published before it takes effect:

```bash
npm run update-agent
```

Avoid re-running `npm run setup` for this purpose, because that would create a duplicate agent.